**`MobileRTCBOAdmin` (Zoom iOS Meeting SDK)**

`MobileRTCBOAdmin` is the iOS Meeting SDK helper for managing Zoom breakout rooms. The breakout rooms reference in the Zoom plugin for Claude shows three of its methods: `openAllRoomsCompletion:` opens every room, `assignUser:toRoom:completion:` places a user in a room, and `closeAllRoomsCompletion:` closes every room. All three take a completion block with an `NSError` parameter.

```objc
MobileRTCBOAdmin *boAdmin = [meetingService getAdminHelper];

[boAdmin assignUser:userId toRoom:roomId completion:^(NSError *error) {
    if (!error) {
        NSLog(@"User assigned");
    }
}];
```